**I just became a lead of an MCP Working Group. What can I typically do without asking anyone else?**

SEP-2149, the Final MCP governance proposal created 2025-01-15, includes an example authority table that gives Working Group (WG) Leads three autonomous decision types. Leads decide meeting logistics and scheduling. They decide how proposals are prioritized within the WG. They also handle triage and closure of SEPs that fall within the group's scope, and this third one carries a condition: the rationale must be documented.

Since that table is an example, check the "Authority & Decision Rights" section of your own group's charter, where each WG explicitly defines its decision authority.